Imagine a coding agent on Claude Managed Agents that is partway through fixing a failing test and would benefit from another model's view before it finishes the turn. The developer can give the session that option by naming a model for it to consult. That arrangement is called the advisor. It is declared on the agent, within the `multiagent` setting, by supplying an enabled type together with the model:

```
advisor: {type: "enabled", model}
```